A consultant produces long written analyses and wants readable paragraphs, with code blocks kept where needed and lists used rarely. A one-line request is too coarse for those distinctions. For detailed control, Anthropic's "Best practices for prompt engineering for 2026" recommends being explicit about formatting preferences and offers a sample instruction, which begins:

```
When writing reports or analyses, write in clear, flowing prose using complete paragraphs. Use standard paragraph breaks for organization. Reserve markdown primarily for inline code, code blocks, and simple headings.

DO NOT use ordered lists or unordered lists unless you're presenting truly discrete items where a list format is the best option, or the user explicitly requests a list.
```

Markdown here means text markup such as headings and bullets. The sample allows lists in just two cases and goes on to ask that items be incorporated naturally into sentences instead of bulleted.